Four models, two documents: that is how detailed documentation is arranged for Claude Fable 5, Claude Mythos 5, Claude Fable 5.1 and Claude Mythos 5.1. The version number decides which link to open. Version 5 of either model leads to https://www.anthropic.com/claude-fable-5-mythos-5-system-card, and version 5.1 leads to https://www.anthropic.com/claude-fable-5-1-mythos-5-1-system-card. Their titles are the Claude Fable 5 and Mythos 5 System Card and the Claude Fable 5.1 and Mythos 5.1 System Card.